A developer building a chat widget for a math club wonders what his code should display if Claude replies without requesting a Wolfram Alpha lookup, and which piece of a multi-part reply is the answer. The Claude Cookbook recipe "Using the Wolfram Alpha LLM API as a tool with Claude" (April 3, 2024) covers both in its Python function `chat_with_claude`. When the first reply, `message`, has a `stop_reason` other than `tool_use`, it serves as the response and no second request is made:

```python
if message.stop_reason == "tool_use":
    ...  # run the tool and assign the second reply to response
else:
    response = message

final_response = None
for block in response.content:
    if block.type == "text":
        final_response = block.text
        break
```

The loop takes the `text` of the first content block whose `type` is `"text"` and stops there. If no text block exists, `final_response` stays `None`.